Preparing an AWS account for Claude Workload Identity Federation (WIF) from a script involves two account-level jobs: switching on outbound federation so that STS can issue identity tokens, and then reading back the STS issuer URL that Anthropic needs. In Python, both jobs belong to the boto3 IAM client, and the enabling call comes first:

```python
import boto3

boto3.client('iam').enable_outbound_web_identity_federation()
print(boto3.client('iam').get_outbound_web_identity_federation_info())
```

The switch is `enable_outbound_web_identity_federation()`, and the lookup is `get_outbound_web_identity_federation_info()`.